To load an exported zip file on a new device, a Claude Desktop on third-party (3P) user opens **Settings > Import & export > Import… > Choose file…**, picks the file, continues to **Review** and clicks **Import**. The app then asks whether the file is the user's own export. One option brings in the sessions with just the projects and attached files they use, and it is labeled **Import sessions only**. The other is reserved for a file the user personally created, and it is labeled **Import as my own**.